**My team calls Claude Opus 4.5 on Google Cloud, and a sister team is on Microsoft Foundry. Do we both follow the same setup for Claude Opus 5.6?**

No, each platform has its own step. Because you're coming from Claude Opus 4.5, use a global or multi-region endpoint if you call the model through Claude Models on Google Cloud (Google managed). That step also covers migrations from Claude Opus 4.6 and Claude Opus 4.1.

Your sister team needs to create a deployment hosted on Anthropic in Microsoft Foundry, and that holds no matter which model they start from.

If anyone at your company uses Amazon Bedrock, their task is to check the endpoint and the regional prefix. That check likewise applies from every starting model.